**Blocking a session that can't load server-managed settings**

An organization may prefer that a self-hosted Claude Code session not run at all rather than run after failing to fetch its server-managed settings. In self-hosted environments (public beta, Team and Enterprise plans), the control for this lives in the runner image. Having no server-managed settings isn't treated as a failure, because a reply from Anthropic's API saying so is a successful fetch. Runners that handle Claude Tag channel sessions must not get the key. On other runners, write this to `managed-settings.json`:

```json
{
  "forceRemoteSettingsRefresh": true
}
```